**An old tutorial told me to end my request with a partial assistant reply, just an opening curly brace, to nudge Claude into JSON. Should I copy that for Sonnet 5.6?**

Don't copy it without checking first. That technique is called prefill: you supply the start of the model's answer and the model continues from there. On Claude Sonnet 5.6 (`claude-sonnet-5-6`), prefill is one of the request settings that can return a 400 error, so the tutorial's advice may produce a rejected request instead of JSON. The migration guide covers it under "Request requirements": https://platform.claude.com/docs/en/models/sonnet-5-6/migration-guide#request-requirements. For prompting advice written for this model, use https://platform.claude.com/docs/en/build-with-claude/prompt-engineering/prompting-claude-sonnet-5-6.